**Does Claude Desktop need Anthropic's servers if inference goes to our own provider?**

*Model traffic goes to our provider, so I assumed losing access to Anthropic wouldn't matter for apps managed by the Enterprise Admin Console. Is that correct?*

Only for apps that are already open. With the console, Anthropic hosts your Claude Desktop 3P configuration and the app has to download it. A device that can't reach `api.anthropic.com` at launch leaves Claude Desktop unable to connect to your inference provider until that download succeeds.

An app that was running when the connection to Anthropic dropped keeps working. If a user can't reach your provider right after launching, check whether the device can get to `api.anthropic.com`.